**Q: I keep seeing "vaults" mentioned around Claude Managed Agents. What are they for, and what can I do with one?**

Vaults hold credentials. They are one of the four core pieces of Claude Managed Agents, alongside agents, sessions and environments.

At the vault level, you can create a vault and archive it. For the credentials inside, you can add them and rotate them. Vaults cover OAuth refresh as well, which matters if your credentials are OAuth-based. One concrete use is the MCP connector: MCP servers are declared on the agent, and their credentials are injected from a vault at the session. The OAuth refresh shape is given at `https://platform.claude.com/docs/en/managed-agents/vaults.md`.